Noor runs two Claude Code sessions in an isolated VM. The receiving one was started with approvals off, but a note from the other session is waiting for her approval instead of arriving.

This is a cross-session messaging safeguard. In `bypassPermissions` mode, and in interactive terminal plan-mode sessions where bypass permissions are available, Claude Code holds a `SendMessage` message from another session for approval when no `crossSessionInbound` value applies. There are exceptions: Claude Code can deliver a message without asking when the sending session identifies itself as also bypassing permission prompts.

Noor can approve the held message. Alternatively, if she leaves the permission mode while messages are held, Claude Code re-applies the inbound rules and delivers any held message that those rules now accept.